Luis has read tomorrow's Criminal Law case once but has not written up a brief of it. He asks to go straight to practice questions and wonders whether skipping the write-up matters.

The `cold-call-prep` skill, from the Law Student plugin in Anthropic's claude-for-legal repository, tells Claude to raise this. If the student hasn't briefed the case yet, Claude is to offer to run the plugin's briefing skill before cold-call prep begins:

```
/law-student:case-brief
```

The skill gives its reasoning in one sentence: "A brief is a cold-call prep tool too." The step is framed as an offer, so Luis can accept it or decline. The plugin's README also says it doesn't write the brief for the student, since every output is meant as a study scaffold.